**Q: Am I right that the S&P Global earnings preview skill saves management quotes to disk right after pulling the transcript, and keeps them word for word?**

Yes. The earnings-preview-single skill in the S&P Global plugin (anthropics/financial-services repository) tells Claude to write `/tmp/earnings-preview/transcript-extracts.txt` while the earnings call transcript is still in context, without waiting. The file opens with the call name, the call's `key_dev_id`, the call date and the fiscal quarter. Its template then has four slots for verbatim quotes, which are copy-pasted exactly and never paraphrased. Each quote carries the speaker's name and title and a context note, such as whether it came from prepared remarks or Q&A. The first slot looks like this:

```
QUOTE_1: "[exact text from transcript]"
SPEAKER_1: [Name], [Title]
CONTEXT_1: [1 sentence on where this appeared — prepared remarks or Q&A]
```